**Decoding a CMEK refusal pasted into a ticket**

*A teammate left this in a ticket with no context: "CMEK keys can only be attached to workspaces in this organization that have inference data retention enabled." Is our key broken?*

That text is about the Claude workspace rather than the key. CMEK stands for customer-managed encryption key, and this refusal appears when someone tries to attach one to a workspace that doesn't retain data. It tells you that your organization uses legacy zero data retention, also called Legacy ZDR. Ask your teammate which workspace they were working on, have that workspace switched to **Standard data retention**, and then attach the key again.